**Q: A coworker sent me a Claude artifact link. It opened fine at the office yesterday, but from the airport I just get "access denied" instead of the content. Did she delete it?**

A: Your network is a likely explanation. If your company is on a Claude Enterprise plan with IP allowlisting, which restricts access to approved IP addresses, then anyone in the organization who opens an artifact from an address that isn't on the allowlist sees an access-denied message in place of the content. An airport connection is unlikely to be among the approved locations. Open the link again from an allowlisted network, and contact your IT administrator if you think you're being blocked in error.